**Setting up the environment for a worker that uses the Anthropic SDK to bill customers. Which variables should be there, and which shouldn't?**

For Linked billing (beta on the Claude API), SDK and CLI code authenticates as your operator service account through federation. Provide the service account's federation settings as environment variables, and point `ANTHROPIC_IDENTITY_TOKEN_FILE` at the file that holds the federation JWT.

Two variables must be absent, because either one outranks federation when it's set:

```bash
unset ANTHROPIC_API_KEY
unset ANTHROPIC_AUTH_TOKEN
```

If one of them lingers, it's used in place of your federation settings. Check for both wherever SDK or CLI code runs.